A game studio generates dialogue for background characters, and its shared request helper attaches randomness settings to every call so that villagers don't all sound alike. Once the studio switched from Claude Haiku 4.5 to Claude Haiku 5.5, the dialogue job began logging errors.

Those settings are the Claude API's sampling parameters: `temperature`, `top_p`, and `top_k`. On Claude Haiku 5.5 they can return an error, which is a breaking change from Claude Haiku 4.5. The required action is to omit all three from requests to Claude Haiku 5.5. Because the helper adds the fields automatically, the developer should edit it so that none of them is sent for this model, and should search individual call sites for places that set `temperature`, `top_p`, or `top_k` directly.